**Refusing an unfamiliar version of an MCP extension**

After a breaking change, an Experimental or Beta extension of the Model Context Protocol (MCP) can keep the same identifier, so the identifier alone does not tell a peer whether it will parse the other side's data correctly. A peer needs some way to decline a version it does not recognize. SEP-3392, the Extension Lifecycle proposal created on 2026-09-25, points to the `revision` setting for this purpose. It helps only where an extension has it, and validating extension data remains mandatory under SEP-2133.